**Decision guide: the connection dropped in the middle of a Claude stream**

Suppose this Python SDK call to the Claude Messages API, which streams an answer with the web search tool, fails partway through. The list `received` holds the text that got through.

```python
import anthropic

client = anthropic.Anthropic()
received = []

with client.messages.stream(
    model="claude-opus-5-6",
    max_tokens=1024,
    tools=[{"type": "web_search_20250305", "name": "web_search", "max_uses": 5}],
    messages=[
        {"role": "user", "content": "What is the weather like in New York City today?"}
    ],
) as stream:
    for text in stream.text_stream:
        received.append(text)
        print(text, end="", flush=True)
```

**Did the request use structured outputs or strict tools?** If so, throw the partial output away and send the request again. Continuing from it is not appropriate.

**Is the model Claude 4.5 or earlier?** A stream cut off by a network problem, a timeout or another error can be picked up where it stopped, so the whole response is not processed twice. Save everything that was received successfully, send a new request in which the partial response is the beginning of a new assistant message, and stream the remainder.

**Is the model Claude 4.6 or later?** The `claude-opus-5-6` call above belongs here. Saving and resuming work the same way, but the middle step differs. The partial response goes into a user message that tells the model to carry on, for example: "Your previous response was interrupted and ended with [previous_response]. Continue from where you left off."

**Which kind of block was open at the break?** Tool use blocks and thinking blocks cannot be partially recovered. Streaming can resume from the most recent text block.

Requests that enable Resumable Messages, which are in beta, have separate steps when the stream reaches `max_tokens` or the server timeout, and when a request that sent a resumption token fails.